**After uploading a temporary file to Claude in PHP, how do I print the moment it expires? And what's the `?->` for?**

Read `expiresAt` on the object that the Files API upload returns and format it:

```php
use Anthropic\Core\FileParam;

$temporary = $client->files->upload(
    file: FileParam::fromString($content, 'report.txt', contentType: 'text/plain'),
    expiresInSeconds: 86400,
);
echo $temporary->expiresAt?->format(DATE_ATOM), "\n";
```

`expiresInSeconds: 86400` makes the file expire one day after the upload. The allowed range is 3,600 to 7,776,000 seconds, and the value can't be changed afterward. The `?->` is PHP's nullsafe operator: `expiresAt` is `null` for a file with no expiry, and the operator skips `format()` in that case. The example uses the Anthropic PHP SDK 0.43.0 or later with no beta header. Expiry isn't a guaranteed-deletion control.